Identity and access setup for Claude in an organization spans single sign-on (SSO), provisioning, roles and permissions, and the management of members and seats. The Help Center covers each topic in its own article: "Set up single sign-on (SSO)," "Set up provisioning," "Roles and permissions," and "Manage members and seats." A further article, "Before you turn on single sign-on (SSO) or provisioning," addresses the stage ahead of enabling either one. Claude Academy lists all five among its admin references.